A tester at a fitness studio reports that the Windows class app keeps tiles on screen for people who have already gone. Marcus, the developer, realizes he never wrote any cleanup for departures or for the end of a class.

Two delegate callbacks cover this in the Windows Video SDK example of the Zoom plugin for Claude (`anthropics/knowledge-work-plugins`). When participants leave, `onUserLeave` calls `UnsubscribeFromUser` for every user in the list; that method unsubscribes the user's canvas, destroys the window and updates the layout. When the session is left, `onSessionLeave` calls `UnsubscribeAll()`, which cleans up all video subscriptions, both self and remote. Here `m_videoManager` is the example's `VideoCanvasManager` helper.

```cpp
void onUserLeave(IZoomVideoSDKUserHelper* helper,
                 IVideoSDKVector<IZoomVideoSDKUser*>* userList) override {
    for (int i = 0; i < userList->GetCount(); i++) {
        m_videoManager->UnsubscribeFromUser(userList->GetItem(i));
    }
}

void onSessionLeave() override {
    m_videoManager->UnsubscribeAll();
}
```